**Q: For debugging I paste a random request ID into each prompt. I've now turned on Claude API prompt caching. Keep it, move it or kill it?**

Kill it if you can, and otherwise move it to the very end of the prompt. Random IDs, UUIDs and timestamps change on every request, which makes them the most volatile input a prompt can hold.

Claude prompt caching compares the exact bytes of the rendered prompt up to each `cache_control` breakpoint, the marker that ends a cached prefix. An ID placed before a breakpoint means that no two requests match there. At the very end, after the last breakpoint, the ID has no cached content behind it to invalidate. The render order is `tools`, `system`, `messages`, so the end of `system` is not the end of the prompt.